To keep a spreadsheet, slide deck, Word document, or PDF that Claude generated, download it from the chat where it was made while it remains available. An Enterprise organization using the Compliance API may be able to retrieve such files that way too, though this is a possibility and not a guarantee. What will not supply them is the organization data export on Team and Enterprise plans, which leaves out these Excel, PowerPoint, Word, and PDF files.